**Decision Guide: Intake or Next Steps in Courtroom5**

Courtroom5 is a civil legal guidance plugin for Claude. Two of its tools advise on what to do in a case, and the choice between them depends on how far the matter has gone.

**Is the plugin meant for this person?** Courtroom5's Claude marketplace listing describes its intended users as people representing themselves. It names employees fired in retaliation, defendants in debt collection lawsuits and homeowners facing foreclosure, and it adds others who are priced out of legal representation.

**Is the open question whether a claim exists and how to begin?** The matching tool is `case_intake_assessment`. This case intake assessment identifies viable claims and first steps. An employee fired in retaliation who has no lawyer and wants to know which claims are viable, and what to do first, fits this description.

**Is the case already under way?** The matching tool is `next_step_guidance`, which gives next-step guidance to users who are mid-litigation. A defendant partway through a debt collection lawsuit, appearing without an attorney and unsure what comes next, fits here.

The two tools can be told apart by the words that describe their output. First steps belong to `case_intake_assessment`, and next steps during litigation belong to `next_step_guidance`.